# Five Near-Misses When Configuring Claude Opus 4.5

Each slip below looks almost correct for Claude Opus 4.5, a deprecated model.

**A hyphen where Google expects `@`.** On Claude Models on Google Cloud (Google managed), the ID is `claude-opus-4-5@20251101`. The hyphenated `claude-opus-4-5-20251101` belongs to the Anthropic managed variant of that service and to the Claude API.

**The Bedrock ID on Claude Platform on AWS.** These are separate platforms. Claude Platform on AWS names the model `claude-opus-4-5`, the same short string that Microsoft Foundry uses and that the Claude API treats as an alias. Only Amazon Bedrock uses `global.anthropic.claude-opus-4-5-20251101-v1:0`, on the `bedrock-runtime` endpoint with the InvokeModel and Converse APIs.

**One price for every cache write.** Prompt caching has two write durations. A 5-minute write costs $6.25 per million tokens and a 1-hour write costs $10, both above the $5 base input price of Claude Opus 4.5.

**Cache reads estimated at the base rate.** Reading from the cache on Claude Opus 4.5 costs $0.50 per million tokens, 10% of base input. A 1M-token 1-hour write followed by four reads of the same content totals $10 + $2 = $12. The 10% figure does not apply to every Claude model.

**The 300k beta header on the wrong model.** `output-300k-2026-03-24` raises the output ceiling to 300k tokens on the Message Batches API. Support covers Claude Haiku 5.5, Claude Sonnet 5.5, Claude Sonnet 5, Claude Sonnet 4.6, Claude Opus 5.5, Claude Opus 5, Claude Opus 4.8, Claude Opus 4.7 and Claude Opus 4.6. The oldest Opus model on that list is 4.6, one version after Claude Opus 4.5.